**What CSS keeps embedded Zoom video at 16:9 when the width changes?**

The Zoom plugin's HD video resolution guide uses a padded wrapper with the video element stretched inside it:

```css
.video-container {
  position: relative;
  width: 100%;
  padding-bottom: 56.25%; /* 16:9 aspect ratio */
}

.video-container canvas,
.video-container video {
  position: absolute;
  top: 0;
  left: 0;
  width: 100%;
  height: 100%;
}
```

The container takes the full available width, and `padding-bottom: 56.25%` supplies the 16:9 shape. It is also given `position: relative`. The inner element, either a `canvas` or a `video`, is absolutely positioned at top 0 and left 0 and fills the container at 100% width and 100% height.